# How to make a Claude Console organization discoverable

Organization discovery lets people who sign up for the Claude Console with a business email address find and join their company's organization. An Admin sets it up on the Security page.

**Before starting:** check whether the organization has single sign-on (SSO) enabled. Discovery isn't available alongside SSO, so SSO has to be turned off before discovery can be enabled.

## Turn on discoverability

1. Log in to the Console as an Admin.
2. Open the Security page. The organization's domains are listed at the top.
3. Locate the domain that people should search for, and click its toggle under **Discoverable**.
4. Under **User provisioning**, find **New member approval** and select either "Approve automatically" or "Require admin approval."

## Allow more email domains

The **Domains** list controls which email domains may discover and join the organization. One entry needs no work: the organization owner's domain appears there automatically. For each further domain:

1. Click "Add domain" under **Domains** on the Security page.
2. Verify the domain.
3. Toggle **Discoverable** on for it.

Two kinds of domain can't be added to the list: personal email domains, such as Gmail, and .edu domains.

Once a domain is discoverable, a colleague who signs up with a matching business address sees the option to join the organization during sign-up.